The offline search in a birdwatching app keeps species descriptions as vectors in a byte buffer that holds only values from 0 to 255. After the backend switched to compact one-byte vectors, numbers such as -47 began arriving and the import failed.

Those vectors are embeddings from Voyage AI by MongoDB, a third-party provider (Anthropic does not offer an embedding model). Voyage AI's 8-bit quantization, meaning conversion to lower-precision numbers, comes in two forms chosen with `output_dtype`. Both return each embedding as a list of 1-byte integers, and they differ in sign:

- `output_dtype="int8"` returns values from -128 to 127.
- `output_dtype="uint8"` returns values from 0 to 255.

The backend had asked for `int8`, whereas the app's buffer matches `uint8`. Before changing the request, the developer should confirm that the chosen model supports that data type, since support depends on the model.